Whale trades, in the Polywhaler plugin for Claude, are the largest recent trades on the prediction markets Polymarket and Kalshi. Claude can filter them by market, category, side, size, wallet or date. Each Polymarket buy comes with its trade score, a 0 to 100 algorithmic estimate about that buy that is not financial advice. Once a market resolves, the plugin also shows how the trade did.